**I have three IDs from a Claude API workspace update in my logs and no labels. Can I tell which is which by looking?**

The prefixes tell them apart, going by the example response for Update Workspace (`POST /v1/organizations/workspaces/{workspace_id}`):

```json
{
  "id": "wrkspc_01AbCdEfGhJkLmNpQrStUvWx",
  "external_key_id": "ekey_01SDCCSbTxrXDpWc1phhtcfK",
  "type": "workspace",
  "user_profile_id": "uprof_01SDCCSbTxrXDpWc1phhtcfK"
}
```

In this excerpt, `wrkspc_` begins the Workspace's own `id`. The `ekey_` value is the `external_key_id`, which identifies a customer-managed encryption key (CMEK) configuration, and `uprof_` begins the `user_profile_id` of the attached user profile. The object labels itself with `type` set to `"workspace"`. One caution applies to the key: on Claude Platform on AWS, the `external_key_id` value for an AWS KMS key is the key's ARN.